Handler code that issues a `GET` request for every incoming Claude Managed Agents webhook needs a separate branch for deletions. A deleted agent, session, environment, deployment, vault or vault credential leaves nothing behind to read, so that branch should skip the fetch and accept the event as the last word. In the beta, the event types to route there include `agent.deleted`, `session.deleted`, `environment.deleted`, `deployment.deleted`, `vault.deleted` and `vault_credential.deleted`.